A university student, Kwame, writes a new example script for the `anthropic` gem. To quiet a complaint about a possibly missing value, he wraps it in a Sorbet helper. The type check passes, and then the script crashes the moment he runs it.

The crash is a `NameError`, and the `CLAUDE.md` guide in anthropic-sdk-ruby explains why. The gem doesn't load `sorbet-runtime`, so Sorbet's `T.*` helpers aren't defined when the code executes. `T.must`, `T.cast`, `T.let` and `T.unsafe` placed in `lib/`, `examples/` or `test/` type-check fine and then raise `NameError` at run time.

The guide reserves `T.*` helpers for `rbi/` only. Kwame removes the helper from his example and gets the checker's approval another way, such as narrowing by class, which the same guide recommends for type problems.